A recruiting-software team cuts its agent's pods off from the internet. One engineer worries that model calls and the connected calendar tool will break, while another assumes nothing can leave any more. Both are mistaken.

In self-hosted Claude Managed Agents on Kubernetes, `egress.mode` in `cma-values.yaml` limits only the sandbox's own traffic, meaning what the pod running shell and file tools can reach. Model calls and connections to MCP servers, such as the calendar tool, come from your server instead. They therefore work in every mode: `closed`, `gateway`, and `publicInternet`.

The same design answers the second engineer. An agent can still send data through model calls and MCP servers, even under this setting:

```yaml
egress:
  mode: closed
```

When the team maps where the agent's data can travel, the calendar MCP server stays on the map whichever mode is set.